**What values does effort take in the Claude API?**

*Is effort a number, or a low/medium/high switch? And where in the request does it go?*

Effort is a string with five levels: `low`, `medium`, `high`, `xhigh` and `max`. It sits inside the `output_config` object of the request, so the full path is `output_config.effort`, separate from the `thinking` field. With the TypeScript SDK:

```typescript
const response = await client.messages.create({
  model: "claude-opus-5-6",
  max_tokens: 16000,
  output_config: { effort: "high" }, // low | medium | high | xhigh | max
  messages: [{ role: "user", content: "What is 27 * 453?" }],
});
```

On Claude Opus 5.6, Claude Sonnet 5.6 and Claude Opus 5.5, this setting governs thinking depth and is `medium` when left unset.